Marco, a translator whose account belongs to several Claude organizations, opens Claude Desktop on his work laptop and sees "Waiting to switch to the required organization". Later the text reads "Couldn't switch to the required organization". He is about to uninstall and reinstall the app.

He doesn't need to start there. In standard Claude Desktop, on a computer login where other accounts are blocked, either message means the app couldn't move his account to one of its allowed organizations. The app tries again on its own, so waiting is a valid response. If Marco would rather act, he can reopen the app, or log out and sign in again.